A network engineer, Dae-won, gets a ticket from the development team. They want Claude to scan their code for vulnerabilities, but the company's GitHub Enterprise Server sits behind a firewall that only lets in traffic from approved addresses. They ask him which addresses to approve.

The tool they are setting up is Claude Security, available in beta on Claude Enterprise plans. For IP address allowlisting with Claude Security, the list to use is the Outbound IP addresses list. A GitHub Enterprise Server instance, or an instance of another Git provider, must allow inbound traffic from these IP addresses so that Claude Security can reach the repositories.

Dae-won adds those addresses to the firewall's inbound rules. Repository permission is a separate step: on GitHub Enterprise Server, an owner installs the Claude GitHub App and grants it access to the repositories.